**I got a bare `\RuntimeException` while streaming Claude output in PHP with Guzzle 7. Why isn't it an Anthropic exception, and is catching it enough?**

The Claude API PHP SDK has no class of its own for a connection that drops in mid-stream. What you see is the HTTP client's exception, and with Guzzle 7 a connection reset raises PHP's `\RuntimeException`. `APIConnectionException` and `APIException` don't cover this case.

Catching it is only half the job. If the server closes the connection in mid-stream, the stream ends with no error at all, and your code holds a partial reply that looks finished. Track whether a `message_stop` event arrived while you read the stream, and treat the response as incomplete when it didn't.